A `messages` list ordered user, system, user breaks a Claude API rule, while user, system alone is valid. The reason is that a system-role entry may be followed only by an `assistant` turn or by the end of the list. A matching constraint covers what precedes the entry: a user message qualifies, and so does an `assistant` message ending in server-tool use. Together these are the placement rules for mid-conversation system messages, the `{"role": "system", ...}` operator instructions that work on models supporting the feature.